Daniel's team at an education startup keeps extending the standing instructions for its tutoring agent, and he wants a real example showing that such a prompt can be cut sharply.

Anthropic gave one from its own product in the October 22, 2026 article "Building agents: When to fold subagents into your main agent loop." It reported reducing Claude Code's system prompt for more advanced models by over 80%. The reduction included cuts related to progressively disclosing skills and tools, a technique in which the agent sees only short descriptions and loads the full skill or tool when needed. The figure applies to more advanced models, and progressive disclosure is named as part of the cuts, not as all of them. Anthropic cites the example to show that one agent can handle a wide variety of tasks without all of its context being loaded immediately into one long system prompt.